**What the prefix check counts as a change**

The prefix check on Claude models with preserved thinking, such as Claude Opus 5.6, treats very small edits before a resent thinking block as changes. One word altered in a tool description is enough. Changing, inserting, moving, or deleting an earlier message counts too, whatever that message's role. Text that comes before a thinking block inside the block's own message is also covered, so editing it counts as a change in the same way.